**Q: I just want one skill packaged as a Cowork plugin. I assumed even the smallest template in create-cowork-plugin includes an `.mcp.json` and a hooks folder. Does it?**

No, the smallest template has neither. The minimal template in the create-cowork-plugin skill's `example-plugins.md`, part of Anthropic's knowledge-work-plugins repository, is a sample plugin called `meeting-notes`. It has one skill and no other components, so it contains only three files:

```
meeting-notes/
├── .claude-plugin/
│   └── plugin.json
├── skills/
│   └── meeting-notes/
│       └── SKILL.md
└── README.md
```

`plugin.json` is the manifest, and `skills/meeting-notes/SKILL.md` holds the skill's instructions. A `.mcp.json` file first appears in the standard `code-quality` template, and `hooks/hooks.json` appears only in the full-featured `engineering-workflow` template.